A property-listing site tags incoming ads by category, and its evaluation script stores three extras per reply: token probabilities for a confidence score, the service tier, and a backend fingerprint. When the developer points the OpenAI Python SDK script at Claude, all three columns come back blank.

Responses from the Claude API's OpenAI SDK compatibility layer, the feature that lets an official OpenAI SDK test Claude models, always leave `logprobs`, `service_tier` and `system_fingerprint` empty. Asking for them changes nothing: the request fields `logprobs`, `top_logprobs` and `service_tier` are ignored.

The script should tolerate blanks in those columns and skip the probability-based confidence score for Claude runs. For labelling each run it can use fields that the layer fully supports, such as `id`, `created` and `model`, and it can judge the tags from `choices[].message.content`.